**Getting JSON from Claude through prompting alone**

A developer who wants parseable JSON from Claude without constrained sampling has four tools, each aimed at a different problem. Extra prose around the JSON can be cut away with string parsing. An unwanted introduction can be avoided by prefilling the start of the assistant's reply, although that works only on Claude Haiku 4.5. Trailing commentary can be removed with a stop sequence. Multiple JSON outputs can each be wrapped in XML tags. These four methods are the recap of the Claude Cookbook recipe "Prompting Claude for JSON mode" (March 3, 2024), which uses the legacy model `claude-haiku-4-5`.